"Building Effective Human Agent Teams" is a short Claude Academy course that carries a Beta label. It is made up of 5 lessons and takes 45 minutes. The course also includes 1 quiz and offers a completion badge. Its topic is the move from single-player AI, where AI serves as an assistant for tasks, to multiplayer AI, where humans and agents work as a team.